**Q: My MCP host treats any resource starting with `skill://` as a skill. Seems like a safe shortcut?**

It's prohibited. SEP-2640, the Model Context Protocol (MCP) Skills Extension proposal (created 2026-04-23, Final), says a host MUST NOT conclude that a resource is a skill merely from its URI scheme, and that includes `skill://`.

A host has two ways to learn that a resource is a skill. One is an entry from `skills/list`, the authoritative record of the skills a server publishes:

```json
{
  "jsonrpc": "2.0",
  "id": 4,
  "method": "skills/list",
  "params": {}
}
```

The other is an explicit reference from the server's `instructions` field, another skill or the user, confirmed through `skills/get`. That method takes a skill's URI; the server answers for a skill it serves and returns an error otherwise.